**Separate Claude API keys per environment**

Separate Claude API keys for development, testing and production are recommended wherever possible. The arrangement has two benefits. First, an organization can correlate its Claude API usage with each internal use case, because every environment has its own key. Second, if one key is compromised, the organization can quickly disable only that use case, which limits the potential damage.